After three hours of changes across a payments service, a developer is ready to commit, but his teammates are offline and he has stared at the code too long to spot mistakes. He normally scrolls through the changes once more and hopes for the best.

Claude Code can give the uncommitted work a review first. Anthropic's Claude Code communications kit lists this prompt for reviewing before a commit:

```
look at my working diff and tell me what looks risky
```

The working diff is the set of changes he hasn't committed yet. The prompt has no placeholders to fill in, and it asks Claude Code for an assessment of risk. He should still verify changes to critical paths himself, because Claude can be confidently wrong.